`keep: {type: "thinking_turns", value: 1}` is the default on older Claude models when thinking is on and `clear_thinking` (a context editing setting) is not explicitly configured. It applies to Opus models before Claude Opus 4.5, Sonnet models before Claude Sonnet 4.6, and Haiku models through Claude Haiku 4.5. With the Claude API's beta advisor tool, this default causes prompt cache misses on the advisor model's side. All turns are kept by default on Claude Opus 4.5 and later Opus models, Claude Sonnet 4.6 and later Sonnet models, Claude Haiku 5.5, and Claude Fable and Claude Mythos models.